**One server definition, many tenant endpoints**

A multi-tenant Model Context Protocol (MCP) service may have a different endpoint per tenant, such as `https://us-cell1.analytics.example.com/mcp`. One listing in the preview MCP Registry can cover all of them: the `url` is written as `https://{tenant_id}.analytics.example.com/mcp`, and each user supplies a `tenant_id` during configuration so the address resolves to the right endpoint. These `{curly_braces}` placeholders are called URL template variables.